**Q: Which ledger data does cash-flow-snapshot read?**

Four kinds. From a connected ledger, the cash-flow-snapshot skill in Anthropic's Small Business plugin pulls the following:

- Bank and cash balances from the balance sheet, with their as-of date, which serve as the opening balance. MYOB holds none.
- The AR (accounts receivable) aging report: customer name, invoice amount, invoice date, due date and days outstanding.
- AP (accounts payable): vendor name, amount due and due date.
- Recurring fixed costs such as rent, payroll and subscriptions, found by looking for recurring transactions.

The supported ledgers are MYOB, NetSuite, QuickBooks, Xero and Zoho Books.